Amara runs the archive of a small local history society. Volunteers keep emailing her questions whose answers sit somewhere in a pile of text files, and she spends evenings searching them by keyword. Her nephew, who knows some Python, offers to build something that finds the relevant material and answers in plain sentences.

A good starting point for him is the Claude Cookbook notebook "RAG pipeline with LlamaIndex", written by Ravi Theja and published on March 1, 2024. RAG stands for retrieval-augmented generation, meaning that answers are produced from retrieved documents. The notebook builds a basic RAG pipeline in Python with LlamaIndex for document retrieval and question answering, with Claude Opus 5.5 as the language model. It runs from installing packages to printing an answer about a sample essay, so he can reproduce it first and then try the society's files.